"invoiced minus recorded, not a P&L" is the label that the month-end-prep skill in Anthropic's Small Business plugin attaches to its stand-in profit figure for Zoho Books. The stand-in applies when the owner cannot export a Profit and Loss report. Claude takes invoiced revenue from `list_invoices`, using `date_start` and `date_end` with `response_option=3` for the summed `total`, and subtracts recorded expenses from `list_expenses` over the same range. The label has to accompany the figure everywhere it appears.